**Targeted removal or an automatic summary**

A conversation with Claude that runs long can be slimmed in a targeted way or a wholesale way. The targeted way picks out particular tool results and clears them client-side. The wholesale way needs no picking, because the server condenses the entire conversation into a summary on its own when the context window limit draws near. Both approaches combine with the memory tool, Claude's store of files that last across conversations. Clearing tool results is context editing, and the server-side summary is compaction.